Suppose an MCP client connects to a server that it does not trust, and one of that server's tools claims to make no changes to its environment. The client should not let the claim influence how it decides on using the tool. Such a claim arrives as `readOnlyHint`, and a claim of purely additive updates arrives as `destructiveHint: false`; either may be inaccurate. The Model Context Protocol specification 2026-07-28 says clients should never base tool use decisions on `ToolAnnotations` from untrusted servers.